Healthy checkouts did not mean a healthy webhook path in the invented incident INC-368, part of Anthropic's On-Call Kit web-shop example. It had been marked stale, then fired again once webhook delivery from the processor degraded. The conclusion drawn was that a proxy signal vouches only for the path it covers, so when the available checks could not reveal an incident's particular symptom, the stale flag should wait and the reason should be stated. The example keeps this in `lessons.md` and in the staleness rules of `ONCALL.md`.